Finding free meeting times, or reading events on shared calendars as well as the member's own, calls for `Calendars.Read.Shared`; the member's calendar events alone are covered by `Calendars.Read`. Mail follows a similar split. Reading a mailbox shared with the member takes `Mail.Read.Shared`, which includes the member's own mail, whereas `Mail.Read` handles just the member's mail. All four are Microsoft Graph delegated permissions pre-selected under **Access** for the Microsoft 365 connector in Claude Desktop, under Claude for Government.